**Q: Can we put the server-side components on our build boxes ourselves, ahead of the first connection from Claude Desktop on 3P?**

Yes. Administrators can preinstall the remote server and Claude Code on SSH hosts, and can keep them up to date afterward. These are the two components that an SSH remote session needs on the host: the remote server starts the Claude Code engine, and the engine edits files and runs commands there while the interface stays in Claude Desktop on third-party (3P). In the standard deploy step, Claude Desktop places both under `~/.claude/remote/` in the SSH user's home directory. Remote sessions remain off until you allow hosts with `sshHostAllowlist`, and they require Claude Desktop 1.40609.0 or later.